**To change one metadata value on a Managed Agents session, I assume I have to resend the entire map, like with tools?**

You don't. Unlike `agent.tools`, which is replaced wholesale, `metadata` in the Claude API's beta Update Session endpoint (`POST /v1/sessions/{session_id}`) works as a patch. Giving a key a string value upserts it, meaning the key is created if absent or updated if present. Giving a key `null` deletes it. Omitting `metadata` from the body preserves what the session already has.

This body upserts one key and deletes another:

```json
{
  "metadata": {
    "order": "1234",
    "draft_note": null
  }
}
```